**How does my CI pipeline switch members to a new plugin build, and how do I undo it?**

*We upload builds through the Claude Enterprise Plugins API. What call makes one live?*

Making a build live is called promoting it: you change the plugin's served version, meaning the version members are served. Send `POST /v1/organizations/plugins/{plugin_id}` with this body:

```json
{"served_version_id": "<the new version's ID>"}
```

Rollback uses the same request. Put an earlier version's ID in `served_version_id`, and members are served that version again. Version IDs carry the `pluginver_` prefix. The call needs an Enterprise Admin API key, and `POST` endpoints accept the `write:plugins` scope. The Plugins API is available to Claude Enterprise organizations only.